Tom, a finance analyst at a newly acquired subsidiary, mentions Claude in a budget channel and gets a message saying it can't help him. He asks his colleagues about it, and nobody else can see the message.

The channel is shared across workspaces in the company's Slack Enterprise Grid. In such a channel, Claude Tag checks which workspaces the sender belongs to before it acts on a request. When it can't confirm that the sender's workspace belongs to the Claude organization the conversation uses, it shows a notice visible only to the sender:

> Claude can't work with you in this conversation: it couldn't confirm that your Slack workspace belongs to the Claude organization this conversation uses. If your workspace should have access, ask its admin to check which Claude organization it is connected to.

Since the notice is private, Tom has to pass it to his workspace admin himself.